**Worked Example: Estimating Claude Haiku 5.5 Costs for an Extraction Job**

An extraction pipeline currently runs on Claude Haiku 4.5 through the Claude API, and its owner is pricing a move to Claude Haiku 5.5, the successor model built for fast, low-cost, high-volume work. The estimate depends on two facts that interact.

First, the Claude Haiku 5.5 rate is set by prompt size. Per million tokens (MTok), a prompt of 100K tokens or fewer is billed at $0.10 input and $0.50 output. Above 100K tokens, the rates are $0.50 input and $2.50 output.

Second, Claude Haiku 5.5 has a newer tokenizer, the component that splits text into tokens. Identical text comes to about 30% more tokens than on Claude Haiku 4.5.

**Case A: a prompt that measured 50K tokens on Claude Haiku 4.5.** Adding about 30% gives roughly 65K tokens, which stays in the lower tier. Input costs 0.065 × $0.10 = $0.0065. An output of 2K tokens costs 0.002 × $0.50 = $0.001. The total is about $0.0075.

**Case B: a prompt that measured 80K tokens on Claude Haiku 4.5.** The same adjustment gives roughly 104K tokens, past the threshold. Input costs 0.104 × $0.50 = $0.052, and 2K output tokens cost 0.002 × $2.50 = $0.005, for about $0.057. An estimate made from the old 80K count would have assumed the lower tier and been far too low.

Capacity is not the constraint in either case. Claude Haiku 5.5 has a 1M context window and 128K max output, compared with 200K and 64K on Claude Haiku 4.5.